**`includeWorktrees` in `listSessions()`**

`includeWorktrees` is a boolean option of `listSessions()`, the TypeScript Agent SDK function that lists past sessions. Its default is `true`. The option applies when `options.dir`, the directory being listed, is inside a git repository: in that case the results include sessions from all of the repository's worktree paths. The call below spells out the default value explicitly.

```typescript
import { listSessions } from "@anthropic-ai/claude-agent-sdk";

const sessions = await listSessions({
  dir: "/path/to/project",
  includeWorktrees: true
});
```